**Q: I spotted Botify in the Claude marketplace. What is it supposed to do for me?**

Botify is a plugin listed in the Claude marketplace at claude.com/marketplace/plugins/botify. It is built around Botify MCP, which, according to Botify's listing, connects the AI assistants a team already uses directly to Botify. The listing names ChatGPT, Claude and a company's own assistants. Botify's stated aim is that anyone on the team can get answers and get work done without opening the Botify platform. The listing sums up the idea this way: "Your work is moving into AI tools. Your Botify data should move with it."